What does frequent advice from a frontier model buy a coding agent? In Anthropic's one measured pairing with frequent consultations, the answer was 1.7 points, a margin at the edge of run-to-run noise and similar to what raising the executor's effort delivers. The price was $2.92 USD per attempt for a 90.1% score, about 2.1 times the executor's solo cost. The test was an internal agentic-coding benchmark, with Claude Opus 5.5 at `high` running the loop and Claude Fable 5.1 as its advisor.